Pagination, range selection, filtering and truncation are features that Anthropic's guide "Building Effective AI Agents" suggests builders consider including in the tools their agents use, each with sensible defaults. The guide also suggests capping tool responses at manageable sizes and offers "something like 25,000 tokens" as an example figure. The aim is to prevent context exhaustion.